Next month Hana begins covering an industry she barely knows. Her research director wants a starting document: what the industry looks like, who competes in it, how the peers compare and which names deserve a closer look.

In Anthropic's anthropics/financial-services repository, the `market-researcher` template covers that request. Part of the equity-research vertical, it turns a sector or theme into an overview, a landscape, peer comps (comparable companies) and an ideas shortlist. When it runs as a Claude Managed Agent, the instruction sent to its session, called a steering event, reads:

```
Primer: <sector or theme>, angle: <text>
```

Hana supplies the sector and the angle. The work is split among three leaf workers, or subagents: sector-reader, comps-spreader and note-writer. Of these, note-writer alone has the `Write` tool. The repository's agents draft work for professional review and do not make investment recommendations.